An agent that builds pub-quiz slide decks reports that it can't find the style guide, and the developer isn't sure where that file ended up inside the container or whether any deck was produced. The Resources tab in the Inspector panel of the Claude Console session viewer settles both points for a Claude Managed Agents (beta) session. The viewer is open to Developers and Admins.

Mounted files, repositories and memory stores are shown at their container paths, so the style guide's real location can be compared with the path the agent tried. Files that the agent wrote to `/mnt/session/outputs` are listed too, along with the skills attached to the session's agents. For each memory store, the tab displays the memories it holds and the changes this session made to them.